**Why one blanket retry policy does not fit plugin calls**

Resending everything that timed out treats three kinds of request as one. An upload may already be stored, so it needs a check first. A deletion of a plugin, or a removal of an installation setting, may have worked, in which case the second attempt gets `404`; with correct IDs, that means success. Reads, validations, served-version changes, and setting an installation setting or marketplace default can simply be repeated. These rules govern `500`, `503`, and lost responses in the Plugins API for Claude Enterprise.